Carrying a container from one Agent Skills request into the next needs a guard, because not every Messages API response has a container attached. The test in Go is a comparison with the empty string. If an id is present, it gets wrapped with `anthropic.String(...)` and stored on the new request's `Container.OfContainers.ID`. The Anthropic Go SDK provides the id to test in `response.Container.ID`.

```go
next := anthropic.MessageNewParams{
    Model:     "claude-opus-5-6",
    MaxTokens: 16000,
    Container: anthropic.MessageCreateParamsContainerUnion{
        OfContainers: &anthropic.ContainerParams{Skills: skills},
    },
    Tools:    tools,
    Messages: messages,
}
if id := response.Container.ID; id != "" {
    next.Container.OfContainers.ID = anthropic.String(id)
}
```